**Is my Claude model covered by SDK refusal retries?**

Look for its ID among these twelve. Mythos and Fable each contribute three: `claude-mythos-5-2`, `claude-mythos-5-1`, `claude-mythos-5`, `claude-fable-5-2`, `claude-fable-5-1` and `claude-fable-5`. Opus also has three, namely `claude-opus-5-6`, `claude-opus-5-5` and `claude-opus-5`. Sonnet has `claude-sonnet-5-6` and `claude-sonnet-5-5`, and Haiku has `claude-haiku-5-5` alone. Together they make up the supported models of the client-side refusal fallback middleware, the beta Claude SDK feature that resends refused requests to a fallback model.